What if there are transcripts worth learning from but the agent never had a memory store? Make an empty one before starting, since a Claude Managed Agents dream (a memory-curation job in research preview on the Claude API) works on a store that already exists, checking, deduplicating and reorganizing it. The ID of the newly created empty store is then passed as the `memory_store` input next to the sessions, as in this Python list:

```python
inputs=[
    {"type": "memory_store", "memory_store_id": store_id},
    {"type": "sessions", "session_ids": [session_a, session_b]},
]
```